Refusals on the Claude API are responses whose stop reason reads `stop_reason: "refusal"`, and they cannot be assumed to cost nothing: some refusals are billed. In a cost profile, the share of responses that end this way decides how they are handled. When that share is meaningful, refusal cost is sized as a line item of its own. Token counts alone do not expose it, so the stop reason has to be looked at directly.